**Q: I've got Claude Desktop on Linux with a Max plan. How do I get Cowork to click around my screen for me?**

That feature is called computer use: Claude clicks, types, and navigates your screen directly. Your plan qualifies, but your operating system doesn't. Computer use in Claude Cowork works on macOS and Windows, not on Linux.

On a Mac or Windows machine, it needs Claude Desktop to be open, and it's available on Pro, Max, and Ultra plans. On Team and Enterprise plans, computer use is in beta and works only once an owner turns it on, and some of those organizations don't have it.